After testing dozens of setups for a sports-recap writer on the Claude API, a developer starts inventing a report format: a winner at the top, a few bullet points below. The losing setups appear nowhere, so readers cannot see how close the alternatives came.

The measured latency search, which weighs many changes on an eval, builds on an existing layout. Its report follows the standard "What to hand back" skeleton used for latency optimization, and fills two parts in a particular way.

Under the results goes a plot or table of every configuration. A configuration is one combination of model, effort and thinking. For the part that covers what was tried, the report uses the options table, with one row per lever looked at.

The developer's recap report therefore shows all the configurations together, in plot or table form. Two added sections cover the rules written beforehand and combinations by configurations.